**Why a tuned Claude agent can still hang**

A stalled call, a reply that keeps going, or a loop that never stops looking things up often lies behind the worst wait times in an agent built on the Claude API. Sending fewer tokens, picking a faster model, or lowering effort and thinking improves median (p50) and 90th-percentile (p90) times while leaving these cases unbounded. They show up as p99 latency, and the remedy is a separate lever: limiting the longest task.